**`usageTags` (beta) in Claude Desktop**

`usageTags` is an MDM key, meaning a name for plist or registry deployment, that configures usage tags in Claude Desktop. It has the type `object[]` and arrived as a beta key in the v18.57950.1 release entry of 2026-12-08, which also covers 18.57950.0. Non-MDM users and Bootstrap configurations place it under `otlp` in JSON. Each object has a string `name`, an array of string `values`, and a boolean `required`:

```json
{
  "otlp": {
    "usageTags": [
      {
        "name": "<string>",
        "values": ["<string>"],
        "required": "<boolean>"
      }
    ]
  }
}
```